**As an admin, what can I do when our policy blocks users' `allowRead` entries and their sandboxed commands need saved SSH and cloud logins?**

Set `sandbox.credentials.preset` to `"none"` in Claude Code's managed settings. Claude Desktop v19.28495.1 (2026-12-15) gave administrators this option in the same release that stopped sandboxed commands from reading those logins where Claude Code's own settings turn on the sandbox. Users normally restore access by adding folders to `sandbox.filesystem.allowRead`, which a policy can block.

Two extra settings apply under conditions. Only if this is your first managed setting, also add the following to keep Claude Desktop's policy:

```
"parentSettingsBehavior": "merge"
```

On Windows, if people use WSL sessions, also set `disableWslSessions` to `false` in machine policy.